A team whose workloads get identity tokens from Okta or SPIFFE will not find a dedicated tile when configuring Workload Identity Federation for the Claude API. Dedicated tiles exist for Kubernetes, Microsoft Entra ID, Google Cloud, AWS and GitHub Actions, and each arrives with its issuer URL pattern and supported JWT match fields filled in. For a standards-compliant provider outside that list, the choice to make in the Claude Console's Connect workload wizard is **Custom OIDC**.